# Troubleshooting: one MCP tool is missing over Streamable HTTP

**Symptom.** A Model Context Protocol (MCP) server returns a tool in its `tools/list` response, yet a client on the Streamable HTTP transport leaves it out. The server's other tools work, and the same tool shows up in a stdio client.

**Likely cause.** The tool has an invalid `x-mcp-header` annotation, the schema property that mirrors a parameter into an `Mcp-Param-{name}` HTTP header. Under specification version 2026-07-28, Streamable HTTP clients MUST reject such a definition by excluding the tool from the `tools/list` result. Dropping only that tool keeps one malformed definition from blocking the valid ones. Clients on other transports, such as stdio, MAY ignore the annotation entirely, which explains the difference.

**First check.** Read the client's log. A client SHOULD record a warning that gives the tool name and the reason for rejection.

**Problems with the value**

- It is empty.
- It does not match HTTP field-name token syntax (`1*tchar`, RFC 9110 Section 5.1).
- It contains a control character, including CR (`\r`) or LF (`\n`).
- It repeats another `x-mcp-header` value in the same `inputSchema`, compared without regard to case.

**Problems with the parameter**

- Its type is not integer, string or boolean. Type `number` is not permitted.
- It is not statically reachable from the schema root.

Integer values must also stay inside the IEEE754 double-precision safe range, −2^53+1 to 2^53−1.

This `inputSchema` breaks two rules:

```json
{
  "type": "object",
  "properties": {
    "region": { "type": "string", "x-mcp-header": "Region" },
    "backup": { "type": "string", "x-mcp-header": "REGION" },
    "weight": { "type": "number", "x-mcp-header": "Weight" }
  }
}
```

`Region` and `REGION` are duplicates once case is ignored, so one needs a different value. `weight` has type `number`, so its annotation has to be removed unless the parameter can become an integer.